# Lecture notes: the subscriber model for async Claude streams in Java

**1. Chunks.** In the Anthropic Java SDK, `messages().createStreaming(params)` splits a Claude response into chunks. A chunk is a `RawMessageStreamEvent`, and it is available for processing on arrival, long before the whole response has to be complete.

**2. Subscription.** The asynchronous form, `client.async().messages().createStreaming(params)`, returns an `AsyncStreamResponse` (package `com.anthropic.core.http`). The caller registers interest with `subscribe()`. Three argument forms are worth knowing: a lambda over chunks, an `AsyncStreamResponse.Handler`, and a lambda followed by an `Executor`.

**3. The handler form.** A `Handler` suits code that must also react to errors or completion. It overrides two methods:

```java
client.async().messages().createStreaming(params).subscribe(new AsyncStreamResponse.Handler<>() {
    @Override
    public void onNext(RawMessageStreamEvent chunk) {
        IO.println(chunk);
    }

    @Override
    public void onComplete(Optional<Throwable> error) {
        if (error.isPresent()) {
            throw new RuntimeException(error.get());
        } else {
            IO.println("No more chunks!");
        }
    }
});
```

`onNext` receives each chunk. `onComplete` covers both endings, and its `Optional<Throwable>` argument tells them apart: a present value is the failure, and an empty one means that the chunks simply ran out.

**4. Threads.** The current thread is not blocked, because streaming runs on a cached thread pool `Executor` that is dedicated to the client. The third form of `subscribe()` overrides that choice for one stream:

```java
Executor executor = Executors.newFixedThreadPool(4);
client.async().messages().createStreaming(params).subscribe(
    chunk -> IO.println(chunk), executor
);
```

**5. Compiling.** The listings use JDK 25's `IO.println`; replace it with `System.out.println` on earlier versions.

**Discussion prompt.** Name the `subscribe()` form that reports a failure through a method of its own argument.